Two UMAP plots display the results of a finished veloVI pipeline run: one of velocity streamlines colored by cell type, and one of latent time, meaning pseudotime derived from RNA velocity. Anthropic's bio-research plugin gives both in the veloVI reference of its scvi-tools skill, where they follow a call to `run_velocity_analysis`. Latent time is plotted by Scanpy's `sc.pl.umap`, and the streamlines come from scVelo's `scv.pl.velocity_embedding_stream`.

```python
adata_velocity, model = run_velocity_analysis(adata)

scv.pl.velocity_embedding_stream(adata_velocity, basis="umap", vkey="velocity", color="cell_type")
sc.pl.umap(adata_velocity, color="latent_time")
```